**What problem are CLAUDE.md files supposed to fix?**

Repetition. Anthropic's guide "Using CLAUDE.md files: Customizing Claude Code for your codebase" frames the challenge for anyone using AI coding agents as giving the agent enough context without repeating yourself. Without a persistent file, you end up explaining the same architectural decisions, testing requirements and code style preferences at the start of every conversation. The guide says this compounds as a codebase grows, because complex module relationships, domain-specific patterns and team conventions don't surface easily. A CLAUDE.md file, the project configuration file for Claude Code, addresses this by giving Claude persistent context about the project.